**An alert that went quiet**

Diego, a DevOps engineer, has a chat alert that fires when a scan of a Claude plugin reports exposed credentials. After mid-December 2026 the alert stops firing, and the logs show no failure. His script compares the scan's reason with the text `credential-exposure`.

The cause is a change to the plugin field `content_scan.reason`, reported with version 2.20.0 of Anthropic's `ant` CLI on 2026-12-14, when plugins gained support outside beta. The field became an enum, a fixed set of values, and those values changed from kebab-case (hyphens) to snake_case (underscores). So `credential-exposure` became `credential_exposure`. Code that compares the old strings stops matching, with no error.

With the field's value held in a shell variable named `reason`, the corrected test is:

```sh
if [ "$reason" = "credential_exposure" ]; then
  echo "alert"
fi
```

Any other hyphenated reason strings in his script need the same change.